Nobody at the ski rental shop remembers to press the button. Its developer built an agent that checks snow reports on the web and writes a short conditions summary, but a person has to start it each morning, and on busy days the summary never appears.

Since the agent runs on Claude Managed Agents, the pre-built harness for running Claude autonomously in managed infrastructure, the fitting feature is scheduled deployments. They provide recurring agent runs on a cron schedule, and scheduled execution is one of the workloads Claude Managed Agents is best for. The developer sets up a scheduled deployment with a daily morning cron schedule, and the run recurs without anyone starting it.

Claude Managed Agents is in beta. On Amazon Bedrock, Claude Platform on AWS and Claude Models on Google Cloud (Anthropic managed), some features and session behavior differ from the Claude API.